Hundred-page service manuals are routine reading for the diagnostic agent at a heating-and-cooling repair company. The operator of its self-hosted Claude Managed Agents server wants to understand what these page reads cost and to keep huge pages from flooding the model.

Two facts apply to `web_fetch`, the tool that reads pages through the inference provider. First, each fetch adds a model request, and the inference provider bills for that request. Five manuals fetched means five additional billed requests.

Second, the server setting `web_tools.max_content_tokens` limits how many tokens of each fetched page the model reads. The operator adds it to the server's settings and applies the change, and the cap then holds for every agent on the server. It works per page, so each fetch still adds its request. Adding the setting also turns on web tools if they were off.